Moving from an experiment to working code is direct, according to Anthropic, when the experiment exposes the request that was sent and the reply that came back. In the Claude Console, Playground (formerly Workbench) does this on every run by displaying the full SDK request along with the API response. Anthropic's stated consequence is that "what works there carries straight into your code."